Deleting many Claude conversations together begins with finding the list where they can be selected. On consumer plans such as Claude Free, Pro and Max, a user moves the pointer over the left side of the window and then picks "View all". That action opens Recents, which is the starting point for bulk deletion of conversations.